**Q: My plan for CI was to log in with `ant` on my laptop and paste the admin token into the job's secrets. Is there a proper route?**

Yes. The `ant` CLI sign-in is meant for a person at a terminal, and the token it produces is short-lived. An automated job whose platform has an identity provider gets its `org:admin` token through Workload Identity Federation (WIF). To enable this, an admin of the Claude Console organization creates a federation rule that grants the `org:admin` scope, which lets the token manage the whole organization.

The identity provider is the deciding condition. If your CI platform has none, a Console Admin API key fits the job better: it is a stored secret that belongs to the organization, not to a person.